# How to add a tenant-wide connector in Claude for Government

These steps are for a tenant administrator in Claude for Government who is adding a connector, the link that lets Claude call tools on a Model Context Protocol (MCP) server run by the agency or a vendor.

1. **Open the card.** Go to **Settings > Config**, find **Integrations**, open the **Connectors** card, and click **Add connector**.

2. **Decide how much control organizations keep.** On the tenant Config page, the first choice is between **May set their own value** and **Must use this value**. Picking **Must use this value** prevents organizations and groups from adding connectors of their own or replacing yours.

3. **Type a Name.** This short identifier accepts only the letters a to z (uppercase or lowercase), digits, hyphens, and underscores. `Ticket_Search-2` is valid; `Ticket Search` is not, because of the space. Members see the name in Claude Desktop with the capitals you typed. Check the existing names first: reusing a name already present at your level, even with different capitalization, replaces that connector along with its tool policy (the setting for which tools members can use).

4. **Enter the Server URL.** This is the address of the server's MCP endpoint, and it has to start with `https://`. Give the address the server actually answers on, never one that merely redirects there.

5. **Pick the Transport.** The setting determines how Claude talks to the server. The options are HTTP and SSE; select whichever your server supports.

6. **Continue through the wizard.** Choose an **Authentication** option, tick the products under **Apply to**, and set the tool policy.